**Just learning this. Can files inside a repo change how my agent behaves on a self-hosted Claude Managed Agents server?**

Yes. An agent can follow skills stored in the `.claude/skills` directory of its session's repositories, so anyone able to commit to that directory can instruct the agent. The setting `git.repository_skills` (`CMA_GIT__REPOSITORY_SKILLS`) is related, but it does less than its name suggests. At its default of `true`, the server tells the session's agent to look for skills in that directory. At `false`, the server stops giving that pointer. The files remain in the repository, and an agent that lists them can still discover a skill and follow it.